A beekeeping journal app saves a reference for every piece of advice that it gets from Claude. Its developer wants that reference even on the odd day when a response arrives in a shape the program can't read as a whole.

The Anthropic Rust SDK (beta) checks each response against its Rust type. A mismatch makes the call return `CallError::Decode(error)`. From there, `error.unvalidated::<Message>()` gives an `Option`, and the value inside is read one field at a time:

```rust
match client.messages().create(params).await {
    Ok(message) => println!("{}", message.id),
    Err(CallError::Decode(error)) => {
        eprintln!("{error}");
        if let Some(message) = error.unvalidated::<Message>() {
            println!("{}", message.id()?);
        }
    }
    Err(error) => return Err(error.into()),
}
```

The two arms use different syntax. A validated message exposes the struct field `message.id`, while the unvalidated one offers the method `message.id()`, which can fail and so takes `?`.